**Q: I'm new to this. Someone sent me a server link to add to Claude. What should I check before I connect?**

That link is the URL of a remote MCP (Model Context Protocol) server, and adding it creates a custom connector to a service that is unverified. Its tools can read, create, modify, or delete data and act on your behalf. Take these precautions:

* Connect only if the server comes from an organization you trust.
* During authentication, carefully review the permission scopes that it requests.
* Monitor for unexpected changes in how its tools behave.

Also be aware of prompt injection risks, although Claude has built-in protections. On Team and Enterprise plans, an Owner adds the connector for the organization (on Enterprise, certain custom roles can too), and members connect with their own account.